With the `"summarized"` display value in the Claude Messages API, nothing distinguishes progress update text from reasoning text. An agent dashboard that wants only the progress updates can have the reasoning blocks left empty while progress update blocks keep their summary text. That behavior needs the beta header `thinking-display-updates-2026-08-18` and the value `"updates"` in the `display` field of `thinking`, which sets the text thinking blocks hold:

```json
{
  "thinking": {"type": "adaptive", "display": "updates"}
}
```